CLAUDE.md files gained the ability to import other files in Claude Code 0.2.107. An import is written as `@` followed by a path and is added to `./CLAUDE.md`:

```markdown
@path/to/file.md
```

With that in place, Claude Code, Anthropic's agentic coding tool for the terminal, loads the additional file on launch.